`uint32_t` is an integer type defined in the standard C++ header `<cstdint>`. The Windows build-errors guide in the Zoom plugin for Claude reports that Zoom Windows SDK headers use this type without including `<cstdint>`, so the compiler does not recognize it. The guide shows these symptoms:

```
Error C2061: syntax error: identifier 'uint32_t'
Error C3646: 'GetAudioJoinType': unknown override specifier
Error C2059: syntax error: ')'
Error C2238: unexpected token(s) preceding ';'
```

The errors surface inside SDK headers, at lines 57 and 65 of `rawdata/rawdata_renderer_interface.h` and at line 139 of `meeting_service_components/meeting_participants_ctrl_interface.h`.